“Account limit reached” in Claude Platform's Verification Portal means that your organization has already linked as many accounts as it can on the cloud you selected. To link more, contact your account team or Anthropic support. The message can also appear when you click **Next** while granting access again to an account that's already linked. In that case, contact Anthropic support and tell them that the account is linked already.